**Do I need to define a tool just to get cited answers?**

*My pipeline retrieves passages before it ever calls the Claude Messages API. I believed citable search results had to come from a tool call. Do I have to fake one?*

No tool is needed in the Messages API. `search_result` blocks can be placed as top-level content, meaning directly in the user message next to your question. That method suits three situations: you already hold pre-fetched results, as your pipeline does; you want to process multiple search results at once; or you want to test citation behavior against content you know. Enable citations on the blocks to get references back. Managed Agents is different, because it accepts search results only in tool results.